**Q: How do I know a Managed Agents workflow run is over, and how it ended?**

Watch for `workflow_run.status_ended`. Claude Managed Agents (beta) emits it once per workflow run, the background work a session's agent starts, as the last of that run's `workflow_run.*` events. The `result.type` value tells you how the run ended:

- `completed`: the plan, a program the agent wrote, finished. This does not say whether the work succeeded.
- `error`: the run failed or reached its time limit, and `result.error` gives the reason.
- `stopped`: the agent stopped the run.

This call lists only the end events for a session:

```bash
curl -G https://api.anthropic.com/v1/sessions/$SESSION_ID/events \
    --data-urlencode 'types[]=workflow_run.status_ended' \
    -H 'anthropic-version: 2026-10-21' \
    -H 'anthropic-beta: managed-agents-2026-04-01' \
    -H "Authorization: Bearer $ANTHROPIC_API_KEY"
```